An automatic "move to trash" filter is how a designer at a pet-adoption platform deals with daily agent safety messages that she never needed. The messages come from risk detection in self-hosted Claude Managed Agents, which emails when a daily check finds new high-risk sessions and when it pauses an agent.

The proper fix is on the server. She asks an administrator to remove her address from `mail.recipients` and apply the change.

The administrator should check one thing first: whether hers is the last address. The server doesn't start when `mail.recipients` is an empty list, so deleting the final entry is not the way to silence everything. To stop all email, the administrator removes the whole `mail` section from the settings file. If other addresses remain, deleting only her entry is all that's required.